Line by line, a parking-app backend team is converting its Python admin scripts into a single Go binary. Two lines refuse to compile: the one that looks up the company's own Anthropic organization, and the one that passes a limit to the member list.

Both use the Admin API, Claude Platform's organization-management API, and capitalizing the Python names is not enough for either. The Python originals:

```python
org = client.beta.organization.retrieve()
users = client.beta.organization.users.list(limit=10)
```

In the Go SDK, the organization info call (`GET /v1/organizations/me`) changes its verb and becomes `client.Beta.Organization.Get(ctx)`. Keyword arguments turn into a typed params value whose name follows the pattern `anthropic.BetaOrganizationUserListParams`, and its `Limit` field is set through `anthropic.Int(10)`:

```go
params := anthropic.BetaOrganizationUserListParams{Limit: anthropic.Int(10)}
users := client.Beta.Organization.Users.ListAutoPaging(ctx, params)
```

Where Python's iterator paged by itself, the Go code loops with `users.Next()` and `users.Current()`, then checks `users.Err()`.